**Our services are polyglot. What's the "iterate over everything" call for sessions in each Claude SDK, and can it run in reverse?**

The Claude client SDKs have an auto-paginating iterator that follows the `next_page` cursor for you. For the beta Sessions API:

```
Python:      for session in client.beta.sessions.list()
TypeScript:  for await (const session of client.beta.sessions.list())
Go:          client.Beta.Sessions.ListAutoPaging()
Java:        client.beta().sessions().list().autoPager()
C#:          (await client.Beta.Sessions.List()).Paginate()
PHP:         $client->beta->sessions->list()->pagingEachItem()
Ruby:        client.beta.sessions.list.auto_paging_each
```

Each one walks through every session. None can run in reverse, because SDK auto-pagination is forward-only. To step back a page, read `prev_page`, the cursor for the previous page, from the response and pass it as the `page` parameter yourself.